On some days the report for a solar-quote assistant says that no installers are limited at all, though staff know of several. The developer's loop exits as soon as a response comes back with no records in it.

The loop is listing Claude Platform user profiles, the records created for each end customer, filtered with `enforcement_status[]=restricted` and `enforcement_status[]=banned`. Its stopping rule is the bug. A list response might contain no user profiles, or fewer than `limit`, while more of the list is still to come. Page size therefore says nothing about whether the end has been reached.

The dependable signal is `next_page`. Process whatever a page holds, even if that is nothing, and request another page for as long as `next_page` has a value. Stop only when it is `null`.